**Individual paid plans and Claude Code metrics**

A person on an individual paid plan, whether Pro, Max or Ultra, currently has no access to the dashboard that reports lines of code accepted, suggestion accept rate, activity trends and top commands for Claude Code. That dashboard is Claude Code usage analytics. It is offered to certain roles on Team plans, Enterprise plans and the Claude Console, where it shows how an organization uses Claude Code, and it is not offered on the three individual plans at this time.